**How to pull daily Claude Code metrics for a Claude Console organization**

The Claude Code Analytics API costs nothing for Claude Console organizations on the Claude API. It is one part of the Admin API, so the organization must have Admin API access before any request can be made.

1. **Get a key.** Ask an organization admin to open the Admin keys page of the Claude Console (platform.claude.com/keys/admin-keys) and create a Console Admin API key. Keys of this type begin with `sk-ant-admin01-...`.

2. **Make the key available to your shell.** The request below reads it from an environment variable named `ANTHROPIC_ADMIN_KEY`.

3. **Send the request.** The path is `/v1/organizations/usage_report/claude_code`, and the key travels in the `x-api-key` header. With cURL:

```bash
curl "https://api.anthropic.com/v1/organizations/usage_report/claude_code?starting_at=2025-09-08" \
  -H "anthropic-version: 2026-10-21" \
  -H "x-api-key: $ANTHROPIC_ADMIN_KEY"
```

4. **Use the results.** The API reports on each user's Claude Code productivity by day. The metrics are sessions, lines of code, commits, pull requests, tool acceptance, and estimated cost by model. An engineering manager could chart commits and pull requests per developer, for example, or compare estimated cost from one model to another.

If the goal turns out to be token usage and cost data and not product analytics, a different API fits: the Usage and Cost Analytics API, which is available to Claude Console organizations and Claude Enterprise organizations alike.